Subskill 2, "Decision & Notification," is the stage of Anthropic's Prior Authorization Review Skill (a Claude Code skill in the anthropics/healthcare repository) that generates the final authorization decision and its documentation. The documentation depends on the outcome. An approved request gets an authorization number, a denied request gets a denial rationale, and a pended request gets specific requests for documentation. The subskill also produces a provider notification letter, documents a complete audit trail and creates a final decision package.